The Productboard connector for Claude has a use for engineers as well. Its Claude marketplace listing states: "In Claude Code, engineers build from the current spec, so what gets built matches what the team agreed." Specs are among the things that teams write in Productboard, a product management platform, and the connector lets Claude work directly with that data.